A developer on a Mac hit two puzzles in one morning. Searches by his coding assistant came back empty in a project full of matches, and later he got errors about his API key.

Claude Code 2.0.30 addressed both symptoms. The release removed support for custom ripgrep configuration, which resolved an issue where Search returned no results and config discovery failed. On 2.0.30 or later that issue is fixed, with the consequence that a custom ripgrep configuration is no longer supported in Claude Code.

The second puzzle can come up when the macOS keychain is locked. Version 2.0.30 added a hint for API key errors in that situation, suggesting this command:

```bash
security unlock-keychain
```

The hint is specific to macOS with a locked keychain, and it points the user to the command to run.